Legal work in areas such as employment, litigation, regulatory matters, privacy, product, corporate, in-house commercial, IP and AI governance has a matching set of reference materials from Anthropic. The set consists of agents, skills and data connectors, and it extends to law students and law school clinics as well. These materials live on GitHub at anthropics/claude-for-legal under the name Claude for Legal.